**How the Claude SDKs set `anthropic-beta`**

`anthropic-beta` is the comma-joined header that carries beta values in the Claude SDKs. A method for a beta API adds that API's `anthropic-beta` value by default, joined with the caller's betas. A helper that needs a beta adds it the same way and doesn't ask the caller to add it. The rule is recorded in the CLAUDE.md of Anthropic's anthropic-sdk-rust repository, among those that the SDKs share.